Promoting an action from bash to a dedicated tool gives it typed arguments that the harness (the developer's code handling Claude's tool calls) can act on. In a Claude API agent, four reasons justify the move:

- **Security boundary:** the action requires gating, as sending a message might.
- **Staleness checks:** an `edit` tool can refuse a write to a file that changed since Claude last read it.
- **Rendering:** the action benefits from custom UI.
- **Scheduling:** read-only tools such as `glob` and `grep` can be marked parallel-safe.